Tokens read from the cache don't count toward input-token limits for most models, so omit them when you estimate peak input for a limit increase on Claude Platform on AWS. Give per-minute peaks for input and output instead of daily totals, and expect them to apply to every model you selected. Different figures for one model, or a need for a higher tier or spend cap, belong with your use case and reason. Add a whole-dollar US estimate of monthly spend and a single reply address. Approximate figures will do in this Claude Console form, opened with **Request higher limits**.